Inspecting a hosted app, its builds, its configuration and its databases is handled by nine tools in one Claude marketplace plugin: `list_apps`, `get_app`, `get_app_health`, `get_app_logs`, `list_builds`, `get_build`, `get_build_logs`, `get_env` and `list_databases`. The plugin that ships them is Nimbus Land, which hosts apps on servers in Canada.